The saas-msa-review skill belongs to the commercial-legal plugin in Anthropic's claude-for-legal repository and reviews SaaS subscription agreements. On top of the standard playbook check, it adds a SaaS-specific overlay of six categories: auto-renewal mechanics, price escalation, data portability and exit, uptime and SLA, subprocessors, and service changes and deprecation. In every category, Claude is told to list what it found in the contract and compare that with the team's own position in `~/.claude/plugins/config/claude-for-legal/commercial-legal/CLAUDE.md`. Hardcoded thresholds from the skill are not to be applied.